**Q: For a drug trial, I believe the clinical-trial-protocol skill stops adverse event collection 30 days after the last dose. Have I got that right?**

Yes, for drugs. Section 8.3.4 in the skill from Anthropic's healthcare plugin (anthropics/healthcare) ends collection 30 days after the last dose, with exceptions. Serious adverse events related to the intervention continue to be collected beyond that period. Device studies may extend collection to 90 days, 6 months or the final visit, depending on device type and potential for late effects, and long-acting agents or biologics may also need a longer period.

Collection begins either at informed consent or at the first dose, and the protocol must specify which. Events between consent and first dose are captured as baseline conditions (medical history).